**Review for conciseness**

The conciseness review is a check on an Agent Skill draft written by Claude A, the Claude instance that helps author the Skill. The developer looks for explanations that were added without need because Claude already has the knowledge. Anything found can be cut by asking Claude A directly, for instance:

```text
Remove the explanation about what win rate means - Claude already knows that.
```